**Q: Our staff use the Google Drive connector all day, so I expected big file transfer numbers in Claude's user analytics. Why don't they show up?**

Those transfers are outside what the fields measure. In List User Activity (`GET /v1/organizations/analytics/users`, a beta Claude API endpoint for Claude Enterprise plans with a `read:analytics` key), `connector_file_download_count` counts a user's completed connector file downloads into any product, and `connector_file_upload_count` counts completed connector file uploads from any product.

File content that a connector takes or returns inside a tool call does not count, which leaves out the Google Drive, Gmail and Microsoft 365 connectors. A transfer on a day when the user had no other activity is not reported either. Both fields are counted from 2026-12-14 and can be null.